Defined roles apply to every member of a human-agent team, a team made up of both people and AI agents. According to the Claude Academy course "Building Effective Human-Agent Teams," each human gets a defined role and so does each agent. The role comes with the right tools for the job, and this holds for humans and agents alike.